During a faculty AI workshop, a kindergarten teacher named Hollis opened the fillable handout that the trainer had emailed, typed two sentences into the opening reflection, and paused. "Where do my answers go?" he asked.

The handout was the learner workbook from Claude Academy's AI Fluency for pK-12 Train the Trainer kit, and the trainer could give a short reply. Each learner's responses stay on that learner's own device. What Hollis enters on his laptop in the warm-up reflection, the core 4D activities, the delegation matrix or the closing commitment remains on his laptop. The same holds for every colleague in the room, each on their own device.